**Archiving a session thread with AWS credentials**

A team running Managed Agents (beta) on Claude Platform on AWS can archive a session thread from the shell. The command uses the region, an access key ID and secret, a session token, a workspace ID, and the session and thread IDs.

```bash
curl https://aws-external-anthropic.$AWS_REGION.api.aws/v1/sessions/$SESSION_ID/threads/$THREAD_ID/archive \
    -X POST \
    -H 'anthropic-version: 2026-10-21' \
    -H 'anthropic-beta: managed-agents-2026-04-01' \
    --aws-sigv4 "aws:amz:$AWS_REGION:aws-external-anthropic" \
    --user "$AWS_ACCESS_KEY_ID:$AWS_SECRET_ACCESS_KEY" \
    -H "x-amz-security-token: $AWS_SESSION_TOKEN" \
    -H "anthropic-workspace-id: $ANTHROPIC_AWS_WORKSPACE_ID"
```

This is the AWS form of the Archive Session Thread call.